The `k12-lesson-plan-creation` skill by Anthropic has a fallback for conversations where the Learning Commons Knowledge Graph, a connector supplying academic standards, is not connected. It tells Claude to draft from best knowledge and to add this footer to the lesson plan: "Generated without the Learning Commons Knowledge Graph. Standards and misconceptions reflect general best practice." Two things are forbidden on this path: inventing Knowledge Graph citations, and attributing content to curriculum materials Claude has not seen.